To pick up a Claude Code task on a remote dev box from a phone or browser, begin in Claude Desktop: the SSH session's first message has to be sent there. If the task is long or runs overnight, Desktop should stay running, signed in, and connected to the remote machine. The feature that carries the session to the other device is Remote Control. Check its requirements first, and connect the session to it after that first message.